A serialized-fiction app sometimes loses its connection mid-chapter. To resume, it sends the partial chapter as the last assistant message and lets Claude Haiku 4.5 carry on. That technique is a prefill, a final assistant turn that the model continues, and Claude Haiku 5.5 rejects it with a 400 error even with thinking off.

On Claude Haiku 5.5 the continuation moves into the user message, for example: "Your previous response was interrupted and ended with `[previous_response]`. Continue from where you left off."

The app may have other prefills, and each has a replacement that depends on its job:

- For output format, use structured outputs, or tools with enum fields when classifying, such as tagging a genre.
- To avoid preambles, ask for a direct answer in the system prompt.
- For context reminders, such as character names, write them in the user turn.

In every case `messages` ends with a user turn.